Before approving a pilot, a claims department manager named Kwame asks how far a plain prompt with category descriptions can go. The Claude Cookbook guide "Classification with Claude" offers a measured reference point. Its prompt-only classifier, running on Claude Haiku 5.5, reached 74% accuracy on 68 insurance test tickets spread over 10 categories. Chance performance with 10 categories is roughly 10%, and the guide's random classifier scored 16% in its run.

Results were uneven. Claims Disputes and Account Management scored 1.00 on precision and recall. General Inquiries had 0.00 recall, so none of its 7 tickets were labeled correctly, and Billing Inquiries got 0.50 on both measures. Confusion between similar categories suggests Claude needs more context for finer distinctions, which the guide supplies next through retrieval-augmented generation (RAG): adding relevant training examples to the prompt.